A bakery owner opening his summary of yesterday's email wants to find the same things in the same places every morning. The inbox-manager skill in Anthropic's Small Business plugin gives its email summary, called the digest, a fixed seven-part shape, in this order:

1. A one-line headline saying how much came in and how much needs the owner.
2. Needs you.
3. Drafted and waiting.
4. Handed off.
5. Covered by someone else.
6. Handled.
7. The approval prompt, which is a single question.

In the skill's worked example the headline reads "63 emails since yesterday. 4 need you." The full text of the draft replies comes after these seven parts.